The `audience` field in an Anthropic federation rule makes the rule reject tokens issued for other applications. In Claude API Workload Identity Federation with Microsoft Entra ID, it must equal the token's `aud` claim exactly. A v2.0 token's `aud` is the client ID of the app registration that represents the Claude API audience, shown as `<APP_ID>` in this excerpt of a rule:

```json
"match": {
  "audience": "<APP_ID>"
}
```

A v1.0 token instead carries the identifier URI passed as `resource`, for example `api://<APP_ID>`.